To bill each shop fairly, a platform that hosts product-advice chatbots for pet stores multiplies all prompt tokens by one flat rate. The resulting totals never match what the Claude API charges.

One rate cannot work when prompt caching is in use, because the response's `usage` object splits prompt tokens into groups with different prices. `cache_creation_input_tokens` counts tokens written to the cache on this request, and those carry a write premium of about 1.25×. `cache_read_input_tokens` counts tokens served from the cache, and those are charged at a reduced read price. That read price differs by model, so no single figure holds for all of them. The third field, `input_tokens`, covers tokens processed uncached at full price.

The developer should record the three fields separately for each request, along with the model used, and apply the matching rate to each.